**Q: Am I remembering correctly that Anthropic's false positive rate on security alerts fell from about a third to single digits after CLUE Triage?**

Yes. Anthropic reported that roughly one in three alerts turned out to be false positives before CLUE Triage, the first-pass alert triage component of its CLUE (Claude Looks Up Evidence) platform, and that the rate has dropped to 7%. Anthropic considers broader coverage perhaps more important than speed. Before CLUE, lower-confidence signals went unexamined because there wasn't time. Now CLUE Triage processes every incoming alert with enrichment, meaning added context from internal systems, and batch processing handles thousands of signals that would previously have been noise in a dashboard.